A marine ecologist at a nonprofit research institute in Chile pays for her lab's software from a small grant, and she wonders whether any AI help is priced for groups like hers. Anthropic's Claude Team plan for scientists is aimed at her case. It lets scientists at academic and nonprofit research institutions around the world get Claude at a discounted rate to start.

She should not treat the discount as settled before applying. Availability is limited, the promotional pricing is not guaranteed, and terms apply. Anthropic confirms the final price after verification at sign-up. To be verified, she confirms her institutional affiliation and briefly describes her research. Most applications are reviewed within 5-7 business days, and an email arrives on approval. A colleague at a for-profit company would be pointed to the Team and Enterprise plans instead.